Yuki, a startup's only backend developer, has written a long spec and knows the build won't fit in one sitting. Last time she tried chaining sessions by hand, early design choices got lost along the way.

Claude Code Projects suits a build or migration bigger than a session. It is in public beta on Pro, Max, Ultra, Team, and Enterprise plans. Yuki opens a project, one ongoing conversation that Claude coordinates, and writes "Build what `docs/spec.md` describes". A request like "Move the app off the deprecated ORM" fits equally well.

The work splits into threads, separate sessions that each take a part. Decisions she asks Claude to remember early on reach the later cloud threads. When the spec changes or she finds a bug during the build, she sends it to the same conversation.